A debate coach wants students to signal when they wish to speak, and wants to feature the current debater's video. The school's IT teacher is scripting this on the Zoom Meeting SDK Web Client View through its global `ZoomMtg` object.

The Client View skill in the Zoom plugin for Claude covers hands, spotlighting and pinning with these calls:

```javascript
ZoomMtg.raiseHand({ userId });
ZoomMtg.lowerHand({ oderId });
ZoomMtg.lowerAllHands({});

ZoomMtg.operateSpotlight({ oderId, action: 'add' }); // or 'remove'
ZoomMtg.operatePin({ oderId, action: 'add' }); // or 'remove'
ZoomMtg.allowMultiPin({ allow: true });
```

`raiseHand` and `lowerHand` raise and lower a hand, and `lowerAllHands({})` lowers all of them. `operateSpotlight` spotlights a video and `operatePin` pins one; both accept `action: 'add'` or `action: 'remove'`. `allowMultiPin({ allow: true })` allows multi-pin. The skill's examples write the key as `userId` for `raiseHand` but `oderId` for `lowerHand`, `operateSpotlight` and `operatePin`.